**Four mistaken beliefs about automatic prompt caching on the Claude API**

Setting `cache_control` at the top level of a Claude API request turns on automatic caching, in which the system chooses where the cache breakpoint (the end of the stored prefix) goes. An explicit marker is a `cache_control` object attached to one content block.

**"The breakpoint always sits on the final block."** It sits on the last *cacheable* block and advances as the conversation lengthens. If the final block is ineligible, the system silently falls back to the nearest earlier block that is eligible. If it finds none, it skips caching.

**"Turning it on cannot make a request more expensive."** It can. Take a prompt that ends in rows retrieved for this request alone, or in a one-off question. The breakpoint lands after that unique tail, and every request pays the cache write premium on bytes that no later request reads. That cost is a pure surcharge. An explicit marker at the end of the shared portion is the remedy.

**"Seeing `cache_creation_input_tokens` proves that caching works."** That `usage` field counts tokens written, and writing is the cost side. When it appears on every response while `cache_read_input_tokens` never reaches the size of the full shared prefix, the pattern points to a breakpoint sitting behind a per-request tail.

**"A marker on the last block overrides the top-level field."** No override takes place. If the marker's TTL (cache lifetime) equals that of the top-level field, automatic caching becomes a no-op. If the two TTLs differ, for example `ttl: "1h"` on one and the 5-minute default on the other, the request fails with a 400 error.